Rate/mix decomposition, as described in the variance-analysis skill of Anthropic's finance plugin, analyzes blended rates across segments that have different unit economics. Gross margin is the skill's example of such a rate. The technique sums two effects over the segments, each indexed by i: one for changes in each segment's rate, and one for volume departing from what the budget mix would imply.

```
Rate Effect = Sum of (Actual Volume_i x (Actual Rate_i - Budget Rate_i))
Mix Effect  = Sum of (Budget Rate_i x (Actual Volume_i - Expected Volume_i at Budget Mix))
```